Two co-founders share a repository for a plant-nursery stock assistant. One keeps credentials in an environment variable, the other logged in from the command line, and they want one line of setup that suits both laptops. The TypeScript client for Claude Managed Agents does this by default. It comes from the `@anthropic-ai/sdk` npm package:

```bash
npm install @anthropic-ai/sdk
```

```typescript
import Anthropic from "@anthropic-ai/sdk";

const client = new Anthropic();
```

With no arguments, the constructor resolves credentials from the environment: `ANTHROPIC_API_KEY`, or `ANTHROPIC_AUTH_TOKEN`, or an `ant auth login` profile. This form is preferred for local development, and it keeps a hardcoded key out of the shared code. The explicit form, `new Anthropic({ apiKey: "your-api-key" })`, is only for when a specific key must be injected. Either client then exposes the Managed Agents calls under `client.beta`, such as `client.beta.sessions.create`.